# Worked example: reading an Inference hooks prompt frame

An AI security server for Inference hooks (Claude Enterprise organizations only) receives a prompt frame before inference starts. This excerpt shows four of its top-level fields.

```json
{
  "type": "prompt",
  "actor": {
    "type": "user",
    "id": "user_01AbCdEfGhIjKlMnOpQrStUv",
    "email_address": "alice@example.com",
    "groups": [{ "name": "Finance" }]
  },
  "source": { "application": "claude-ai", "client": "web" },
  "messages": [
    {
      "role": "user",
      "content": [
        { "type": "text", "text": "Summarize the attached report." },
        {
          "type": "attachment",
          "file_name": "q2-report.txt",
          "media_type": "text/plain",
          "size_bytes": null,
          "text": "Q2 revenue grew 14% quarter over quarter..."
        }
      ]
    }
  ]
}
```

**The user.** `actor.groups` has one object, so Alice is in one group, named Finance. The list would include it whether it was made in claude.ai or provisioned by the identity provider. A user in no groups would have `[]`.

**The app.** A `client` of `"web"` means a browser page, possibly a phone's. In a prompt frame it normally describes the app that sent the latest user message. The other named values are `"mobile"`, `"desktop"`, `"cli"`, and `"ide"`.

**The message.** The entry has the `user` role and two blocks, distinguished by `type`. The other role is `assistant`, and the other block types are `tool_use` and `tool_result`. A tool result would sit under `user`, as in the public Messages API.

**The file.** The `attachment` block gives the original name, the media type, and the text. `size_bytes` is `null` because the original size isn't known here. The raw bytes are absent, as in every prompt frame.

The report's text landed in the attachment this time, but document text can also come in a `text` or `tool_result` block. Had Claude received only the file's path, the transcript would contain just the text that tools returned from the file.